A team planning to let users log in to a production app with their Claude accounts should expect that endpoints may change, parameters may differ later, and behavior may shift. The reason is the release status of Sign in with Claude: Anthropic offers it as a Beta Service, meaning prerelease software that might not suit production. The Service Specific Terms and the team's agreement with Anthropic, for example the Commercial Terms of Service, cover its use.